**Q: How does the Messages API runtime for Anthropic's `commerce-agents` merchant agent handle caching and thinking on its model calls?**

Each model call made by `merchant_agent_runtime` carries a cache breakpoint on the newest persisted message, a behavior named `rolling_conversation_cache`. The breakpoint is placed on the outgoing request only. For thinking, every call sends it in `thinking_mode` at `thinking_effort`. That covers the calls of the main turn loop and also the calls of the analysis delegate, the loop that runs behind the `run_analysis` tool.